An administrator connecting Claude Desktop to Claude for Government may find no **Developer** menu, and so no way to open the built-in configuration window. The fix is the same on first setup and at any later point when the menu is missing. Open **Help** (on Windows, reach it through the ☰ application menu on the sign-in screen), choose **Troubleshooting**, confirm the prompt for the next item, and let the app relaunch. The item to choose there is **Enable Developer Mode**.